**Q: In Claude Code's auto mode, if a subagent's command gets blocked, do I ever get a say?**

Yes, under one condition. Claude Code 2.1.349 (December 16, 2026) improved auto mode, one of Claude Code's permission modes, to also ask you about a command that it blocked in a subagent. The question comes once the subagent has finished, so expect it after the subagent's work ends rather than at the moment of the block. The condition is the connection: the improvement was reported for sessions connected to Anthropic directly. Use `claude --version` to confirm that you run 2.1.349 or later.